The `Credentials` and `Workspace` sections of `ant auth status` output each mark a winning row with `(active) *`. For the Claude Platform `ant` CLI signed in through OAuth, they look like this:

```text
Credentials
  (active) * Profile (user_oauth) [via active_config]       sk-ant-oat01-EXA...
...

Workspace
  (active) * Workspace                                      wrkspc_01... (Engineering)
```

Here a profile's `sk-ant-oat01-` token is the selected credential, and Engineering is the workspace. The command is a status report and not a health check, so scripts shouldn't rely on its exit status.